`stop_reason.type` on the `session.status_idle` event in Claude Managed Agents can be `"end_turn"` even when the turn was refused, that is, when a safety classifier stopped the response. A check of that field alone can therefore miss a refusal. Check `stop_details.type` on the same event too, and treat the turn as refused if either one is `"refusal"`. Managed Agents streaming refusals are in beta on the Claude API and Claude Platform on AWS.